How little can a developer spend when buying credits for the Claude API? A $3 purchase falls short, while $5 is enough, because Anthropic sets the lower limit for a credit purchase at $5 USD. The purchase is made in the Claude Console, on the Billing page at `platform.claude.com/spending/billing`, where major credit cards are accepted for standard accounts.